**Bash tool on Claude 4-generation models**

The bash tool (`bash_20250124`), the Claude API client tool for shell commands that an application executes on Claude's request, supports six Claude 4-generation model IDs. Four are Opus models: `claude-opus-4-8`, `claude-opus-4-7`, `claude-opus-4-6` and `claude-opus-4-5-20251101`. One is a Sonnet model, `claude-sonnet-4-6`, and one is a Haiku model, `claude-haiku-4-5-20251001`. Two of the six IDs end in a date, and that suffix is part of the ID.